**Q: Paging through the Claude Enterprise cost report, got HTTP 410 halfway. Retry the same cursor?**

No, restart from the first page. A cursor from `GET /v1/organizations/analytics/cost_report` can expire after the underlying data refreshes, and the request then returns HTTP 410.

In normal paging, when `has_more` is true, pass the `next_page` value as the `page` parameter and keep every other parameter unchanged. When `has_more` is false, `next_page` is null. Here `$NEXT_PAGE` holds the previous response's cursor:

```bash
curl -G https://api.anthropic.com/v1/organizations/analytics/cost_report \
    -H 'anthropic-version: 2026-10-21' \
    -H "Authorization: Bearer $ANTHROPIC_API_KEY" \
    -d 'starting_at=2026-09-01T00:00:00Z' \
    -d "page=$NEXT_PAGE"
```

This legacy endpoint needs a Claude Enterprise plan and a `read:analytics` key. New integrations should use `GET /v1/organizations/analytics/cost`.